**When the helper is beta but the tool is not**

A beta label on a helper does not mean the underlying tool is beta. A developer who adopts the memory tool helpers, or the SDK toolsets for browser and computer use, is taking on beta features, as is anyone who adds the advisor tool. The three tools behind those helpers (memory, browser use and computer use) have no such label. This split applies to the Messages API on Claude Models on Google Cloud (Anthropic managed), the offering that Anthropic runs and Google Cloud bills.